A freelancer who builds Claude-powered tools for small shops keeps a reusable spreadsheet of platform features, with one row per feature and a column for how each handles data. The row for sending request traces to a monitoring service is still blank.

For OpenTelemetry export from the Claude API, the entries are these. The feature is eligible for zero data retention (ZDR), with restrictions that apply to Covered Models. A span has the same ZDR eligibility as the feature that produced it, so eligibility depends on what the traced request used. Organizations under HIPAA can export metadata. Spans produced by an SDK take a separate route, going straight from the developer's environment to the developer's own exporter. Once data is delivered, the service the developer picked holds it, outside Anthropic, under that service's retention and access controls.